**Customizing the plugin warning and mod order in Claude Code**

To make an organization's mods run ahead of any mod a user installs in Claude Code, set `prependPlugins`, which is accepted in managed settings or in the user file `~/.claude/settings.json` and nowhere else. For putting the organization's own wording into the trust warning for plugins, the key is `pluginTrustMessage`. That one is stricter in scope, because only organization-deployed managed settings can carry it.